**Step 3 of the GKE `v1beta1` migration: `ownerReferences`**

Step 3 of the migration to the `v1beta1` Agent Sandbox API on GKE points what existing Claude Managed Agents sandboxes own at the new version. It finds the PVCs, Secrets, pods and Services in the namespace of the `cma-sandboxes` Helm release whose `ownerReferences[0].apiVersion` is `agents.x-k8s.io/v1alpha1` and replaces the value with `agents.x-k8s.io/v1beta1`. Without this step, once `v1alpha1` is gone, Kubernetes leaves a volume or a Secret behind when it deletes the sandbox.

```sh
for object in $(kubectl -n cma get pvc,secrets,pods,services -o jsonpath='{range .items[?(@.metadata.ownerReferences[0].apiVersion=="agents.x-k8s.io/v1alpha1")]}{.kind}/{.metadata.name} {end}'); do
  kubectl -n cma patch "$object" --type=json -p '[{"op":"replace","path":"/metadata/ownerReferences/0/apiVersion","value":"agents.x-k8s.io/v1beta1"}]'
done
```